A huge spike in users followed when Cyera enabled Claude for its employees, driven by people who had prior experience with Claude or another kind of AI. Not everyone responded that way: for another group it was an unfamiliar tool that they didn't trust. This account of reactions running across the full range comes from Joe Tustin, who serves as Principal Technologist for Applied AI at Cyera.